A career-coaching app is about to let Claude remember people between visits. In conversation, users share target roles and interview feedback, but also home addresses, phone numbers and sometimes the password to a job board. The developer is deciding what may be written down.

The feature is the Claude API memory tool, a client-side tool through which Claude keeps files in a `/memories` directory that persist between sessions. Two different rules apply to its contents. Personally identifiable information (PII), such as the addresses and phone numbers, calls for caution: data privacy regulations (GDPR, CCPA) should be checked before user data is persisted. Secrets are stricter: API keys, passwords and tokens are never stored in memory files, so the job-board password is excluded outright.

Since the app has many users and the reference implementations include no access control, its tool handlers also need per-user memory directories and authentication.